**New hire here. Our agent config names two models, an "executor" and an "advisor." The executor is now Claude Fable 5.2, and someone suggested pointing the advisor at a Claude Opus model. Allowed?**

Not with that executor. In an advisor tool setup, the advisor has its own `model` setting, separate from the executor's. When Claude Fable 5.2 is the executor, that setting must be one of two values: `claude-fable-5-2` or `claude-mythos-5-2`. A Claude Opus model doesn't qualify, and neither does a leftover `claude-fable-5-1`.

Which of the two you choose depends on access. Claude Mythos 5.2 has the same capabilities as Claude Fable 5.2 but is available only to organizations verified through Anthropic's verification programs, such as the Cyber Verification Program. Without that verification, use `claude-fable-5-2`.